**Q: If Claude Code could build most of Helix for Datadog, what problem was left for Temper to solve?**

Shipping was the problem that remained. Helix is Datadog's Kafka-comparable streaming service, and Sesh Nalla, Datadog's VP of engineering, said that with it "the bottleneck moved again." Agents could build large parts of the system, but in his words "humans still have to coordinate to ship the work to production through tools and mechanisms built for humans." According to the July 2026 claude.com article on the project, Datadog therefore needed a way for agents to build their own tools in a verified, policy-driven runtime environment. That runtime was Temper.